**Keeping a model choice after a restart**

A user whose project pins one model may still pick another and want that pick to last beyond the current run. Claude Code 2.1.117 made such selections survive a restart despite the project's pin. To make the model's origin visible, the header shown at startup indicates when a project or managed settings pinned the active model. Anthropic's changelog files both changes as improvements to the `/model` command.